The end-to-end judge in the Claude Cookbook's retrieval augmented generation (RAG) guide (July 2, 2024) graded on substance. In the recorded run, Claude 3.5 Sonnet compared each generated answer with a reference answer and marked it correct when the core meaning was preserved. Different wording did not count against an answer, and neither did additional detail. The judge marked an answer incorrect in two situations: when it contradicted the reference answer, or when it left out a critical point that the reference answer contained.